# The Landscape Pillar of the In-House Litigation Interview

The litigation-legal plugin in Anthropic's claude-for-legal GitHub repository is set up through a skill called `/cold-start-interview`, which questions a lawyer about their practice and writes the answers into a practice profile. For in-house counsel the interview is divided into pillars. "Pillar 2 — Landscape" holds the litigation-specific context, while general facts about the company are gathered earlier, in the Pillar 0 company profile.

Seven topics make up the pillar. It opens with business context, a single paragraph on what the company does and why it gets sued. Dispute patterns follow, meaning matter types, their frequency and the company's posture. The remaining five are frequent adversaries, the outside counsel bench, frequent fora, document storage and conflicts clearance.

The outside counsel bench is the set of law firms the company uses. The skill tells Claude to record the firms, lead partners, matter type, rate posture and engagement letter status, and to request the company's outside counsel guidelines as a seed document, an existing document that Claude can read and learn from. These answers feed the `/oc-status` skill, which later drafts weekly status requests to the same firms.

Document storage takes three questions: where matter documents live (filesystem, Drive, SharePoint, Box, Gmail, CLM, DMS or eDiscovery), what the default matter folder pattern is, and how documents are shared with outside counsel. CLM refers to a contract lifecycle management system and DMS to a document management system.

Conflicts clearance closes the pillar. Claude is to ask how the team runs conflicts, who does the work, and whether clearance is a hard block on intake or proceeds in parallel with it.